"Securing & Governing Claude: The Compliance API and Security Integrations" is an on-demand webinar from Anthropic's Product team. It runs 30 minutes and covers recent launches that help organizations secure and govern Claude. The intended audience is Enterprise plan admins together with security, compliance and governance teams. Its featured speakers are Dor Fledel of Anthropic Product, Mark Dominguez of Customer Success at Anthropic, and Ally Mueller of Anthropic GTM.